**My calendar tool sometimes throws. Should I let the exception stop my Claude agent?**

No. In a Claude API tool-use loop, catch the error and report it to Claude. Failures are normal: a calendar API may refuse an event because the guest list is too long, or a date may arrive malformed. Put the error message in a `tool_result` block (the block your application uses to answer Claude's `tool_use` request) and set `is_error: true` on it. In Python, with `block` as the `tool_use` block and `exc` as the caught exception:

```python
{
    "type": "tool_result",
    "tool_use_id": block.id,
    "content": str(exc),
    "is_error": True,
}
```

Send that back in the next user message, and the loop keeps running instead of crashing.